**`anthropic.compaction` span**

`anthropic.compaction` is an OpenTelemetry span that the Claude API emits when it compacts the context. It appears for both Messages API requests and Managed Agents sessions, and its span kind is `INTERNAL`. The span sits under the work during which compaction took place. For a Messages API request, the parent is that request's `anthropic.messages.create` span. For a Managed Agents session, the parent is the `anthropic.session.turn` span of the turn in which the API compacted the context.